**Q: I have class tomorrow and my professor cold-calls. Does Anthropic's law student plugin have anything for that?**

Yes. The Law Student plugin in Anthropic's GitHub repository anthropics/claude-for-legal includes a skill called cold-call-prep, which you invoke like this:

```
/law-student:cold-call-prep
```

It does three things. It predicts the questions your professor is likely to ask about the assigned case, drills you on those questions Socratically (asking you and pushing back rather than lecturing), and flags where you are shaky. The flagging tells you what to re-read before class. Like the rest of the Law Student plugin, its output is a study scaffold and not a model answer.